Support tickets for Gabriel's online music lessons fall into two piles: headsets plugged in mid-lesson, and choppy connections. He wants to know what his browser app can listen for in each case. The quick reference table of Zoom Video SDK for Web events in the Zoom plugin for Claude has a row for each pile.

The Device row lists `device-change`, fired when devices are added or removed, and `device-permission-change`, fired when device permissions change. The Network row lists `network-quality-change` and the `*-statistic-data-change` events. That pattern matches `video-statistic-data-change` and `audio-statistic-data-change`.

Gabriel starts with network quality:

```typescript
client.on('network-quality-change', (payload: {
  userId: number;
  type: 'uplink' | 'downlink';
  level: number;  // 0-5 (0=unknown, 1=bad, 5=excellent)
}) => {});
```

A `level` of 0 means unknown, while 1 means bad.